Keeping a record of the requests your project sends to Claude Models on Google Cloud (Anthropic managed) takes a settings change in Google Cloud. Open the project's audit log settings and enable logging for `claude.googleapis.com`. The logs to enable are the Data Access logs of Cloud Audit Logs. They come in several types, and the API routes don't all write to the same one, so choose every type instead of a subset.